An IT administrator at a stamping plant asks whether the manufacturing plugin might pull in new software on its own when someone wants an 8D as a Word file.

Claude for Manufacturing's shared reply rules say it must not. To write Word or Excel copies, the skills are told to use the session's Word or Excel skill where there is one; Cowork has both. Otherwise they use `python-docx` or `openpyxl`, but only where already installed. They are never to install a package for it, and never to hand-build the file's XML, because a file Word cannot open is worse than none.

With no writer available, a skill writes no file and says so in one line: "No Word copy this session: no Word writer available." The person still has the content, since the reply already holds the document in full.